**Is the penalty for going from `medium` to `low` effort about the same on every kind of task?**

No, it varied widely in Anthropic's runs of a single Claude Opus 5.5 agent on the Claude API, where `medium` is the model's default effort.

| Set | Typical-task time at `low` | Score at `low` |
| --- | --- | --- |
| DRACO (deep-research tasks) | 84% less | 13.3 points lower |
| HLE (Humanity's Last Exam, exact-answer questions) | 30% less | 3.4 points lower |
| Physics set (internal research-level problems) | 47% less | 14.0 points lower |

DRACO showed the largest time saving, and HLE lost the least score while also saving the least time. The physics set gave up the most points for a middling speedup. Typical-task time is the median, over tasks, of each task's time ratio between the two settings.